The Canva connector, found in the Claude marketplace on claude.com, includes three folder tools and one commenting tool. The folder tools are create-folder, move-item-to-folder and list-folder-items. The commenting tool is add-comment-thread-to-design. Together these four account for the folder organization and commenting portions of the connector's 17 tools.